**Decision guide: four early choices for a Claude application eval**

An eval pairs input examples with a runner that executes the Claude app and a grader that scores each output. These questions come up before any of it is written.

**The app does several jobs. How many evals are needed?**
Count the flows, the distinct tasks the application carries out. The rule is one eval for each, so six flows mean six separate evals. Build the one currently requested and stop there instead of designing a single eval that spans them all.

**Is an eval framework required?**
No. There is no obligation to adopt a framework, rearrange the repository or convert inputs to a specific schema. The runner is usually a plain Python script, though a CLI or a pytest suite also works. Look at how the code is organized today and shape the eval to it.

**Should code or a model do the grading?**
If the property can be verified programmatically, choose the programmatic check. For example, code can test whether an output equals an expected label. An LLM grader, a model that scores outputs against a rubric, is the option for qualities with no such check. It is handy and mostly sensible, but it is open to gaming and may latch onto surface features, so have a person inspect sample grades before freezing the rubric.

**Can inputs come from production traffic?**
They can, provided the questions of data retention and personally identifiable information (PII) are answered first. Ask them before pulling any data. Raising them after the input file has been committed is too late.